# Troubleshooting a self-hosted Claude Managed Agents upgrade to 0.20.0

**`helm upgrade` fails (Kubernetes).** Check that `release: 0.20.0` appears at the top level of every values file that you copied to the new archive's top directory. That covers `cma-server-values.yaml` for the server and each sandbox values file, such as `cma-values.yaml`.

**Helm reports success, but the old images are still running (Kubernetes).** One of the copied values files probably sets `image.tag`, `image.reference`, or `image.references` to the previous images. Point that value to the new ones.

**A database restore fails (Kubernetes).** One possible cause is a backup made with a `pg_dump` whose major version differs from the database server's, which is 16 or later. Match the versions and test the connection before the upgrade. The default install stores the database password in the `cma-server-db` Secret.

**The new stack doesn't start (Docker Compose).** A umask stricter than `022` causes this. Run `umask 022` before you extract the archive, and extract it in a permanent directory, because that is where the new stack runs.

**The server makes model calls with an unexpected URL or credential (Docker Compose).** Compose passes certain variables from your shell to the server, which uses them for model calls. Clear them in the terminal before running Compose commands:

```bash
unset ANTHROPIC_BASE_URL ANTHROPIC_API_KEY ANTHROPIC_AUTH_TOKEN
```

**The old release no longer starts (either platform).** A setting that it doesn't support may have been added to its files. The per-release changes, which you apply from the newest listed release back through your own, go only in the new release's files unless an item says otherwise.